Elevator technicians ask a field-service app about fault codes, and Claude answers from a reference file that has grown to 320 lines. Door-sensor faults are near the end, and nothing at the top hints that they are covered.

The file belongs to an Agent Skill, a folder where `SKILL.md` points Claude to supporting files that it loads as needed. For such reference files the threshold is 100 lines: anything longer should open with a table of contents.

```markdown
# Fault codes

## Contents
- Drive and motor
- Brakes
- Control panel
- Door sensors
```

The reason is that Claude might preview a file with a partial read. A contents list at the top shows the full scope of the file even in that preview. Claude can then read the whole file or jump to the section it needs, in this case the one on door sensors.